**Grading RAG answers with a model judge**

To decide whether a retrieval augmented generation (RAG) pipeline answered a question correctly, a model can check the generated answer against a known correct one and report a verdict in this shape:

```
<content>
<explanation>...</explanation>
<is_correct>true</is_correct>
</content>
```

This is how the end-to-end evaluation works in Anthropic's Claude Cookbook RAG guide (July 2, 2024), where Claude 3.5 Sonnet judged the recorded run. It takes time: 100 Basic RAG questions needed roughly 8 minutes 45 seconds. Depending on usage tier, full evaluations can run into rate limits, and the complete end-to-end evaluation can be skipped to conserve tokens.